**Q: What goes in the DBHub config for a read-only Postgres agent in the Claude Agent SDK, and where does the file live?**

Create a file named `dbhub.toml` next to your script. DBHub, the MCP (Model Context Protocol) server that gives the agent database access, needs two blocks in it:

```toml
[[sources]]
id = "production"
dsn = "${DATABASE_URL}"

[[tools]]
name = "execute_sql"
source = "production"
readonly = true
```

The `[[sources]]` block names the database `production` and takes its connection string from the `DATABASE_URL` environment variable, which you set before running. The `[[tools]]` block attaches `execute_sql` to that source. Keep `readonly = true`, because without a restriction the tool runs any SQL the agent emits, including writes.